Marta maintains a TypeScript style guide as a skill (a `SKILL.md` file of instructions) and pulled it into her team's automated pull request reviews. The reviews seem blind to her rule about array syntax, and she suspects the code samples are arriving garbled.

She is right. When the root `REVIEW.md` includes a skill file, Code Review changes some characters in that skill's text before a review reads it:

```text
In SKILL.md:       Use `items[0]`, never `List<String>`.
The review reads:  Use ˋitems(0)ˋ, never ˋList< String>ˋ.

In SKILL.md:       Run `ps | grep api` and ask @alice.
The review reads:  Run ˋps ¦ grep apiˋ and ask @ alice.
```

Backticks turn into ˋ, square brackets turn into parentheses, a pipe becomes ¦, `List<String>` gains a space after the angle bracket, and @alice becomes @ alice. Marta's `items[0]` sample therefore reaches Code Review looking like items(0).